Download, save to a temp folder, read back, encode, clean up: a concert-listings site runs five steps for every gig poster it wants described. All of those posters already live at web addresses on the site's image host.

For a picture that is hosted online, Claude vision takes the address directly. The `type: "image"` block uses a `source` whose `type` is `"url"`, so the code reads no file and does no base64 encoding. With the Claude API TypeScript SDK, the pipeline shrinks to one call:

```typescript
const response = await client.messages.create({
  model: "claude-opus-5-6",
  max_tokens: 16000,
  messages: [
    {
      role: "user",
      content: [
        {
          type: "image",
          source: { type: "url", url: "https://example.com/image.png" },
        },
        { type: "text", text: "Describe this image" },
      ],
    },
  ],
});
```

The `"base64"` source type remains the option for posters that exist only as local files.